A common assumption when tracing the Anthropic TypeScript SDK with OpenTelemetry is that a tracer provider handles everything, headers included. It doesn't. The SDK sends `traceparent` and `baggage` by way of whichever propagator (the component that fills in those headers) is registered globally, and the `TracerProvider` class in `@opentelemetry/sdk-trace` leaves that slot empty. The setup therefore needs an explicit extra line that passes your propagator to `propagation.setGlobalPropagator(...)`.

```typescript
import { propagation } from "@opentelemetry/api";

propagation.setGlobalPropagator(propagator); // your propagator instance
```